The deck-refresh skill in Anthropic's financial-services repository sets limits on what Claude alters. Slides are not rebuilt: if a slide's narrative no longer makes sense with the new numbers, for example when it says "margins compressed" but margins went up, Claude flags it instead of rewriting it. Unit style also stays put. If the deck uses `$MM` and the user's mapping of old to new values says `$M`, Claude is told to match the deck.